A new bakery owner opens his very first business health report and finds a note at the top asking him to check a few numbers before he relies on the colors below. He wonders why it is there.

The note is intended. In the thresholds file of the business-pulse skill, part of Anthropic's Small Business plugin, some cutoffs carry a marker comment, for example:

```
**Cash runway**
- 🟢 ≥ 6 months  # TODO: confirm with owner
```

Any threshold marked `# TODO: confirm with owner` should produce a note at the top of the first pulse output, so the owner knows to tune it. The six-month green line for cash runway is one such value, and the monthly revenue target used for pipeline coverage carries a similar marker, `# TODO: confirm target with owner`. The baker's job is to say whether those defaults fit his business and adjust them if not.